Hana runs IT for a school district and is building a Zoom Team Chat app that staff will install and authorize. She wonders which setting holds the address that the app is called back on during installation. In the Team Chat environment variable reference of the partner-built Zoom plugin (in Anthropic's knowledge-work-plugins repository), that setting is `ZOOM_REDIRECT_URI`, described as the callback URL for installs and auth.

The key is conditional: it is needed for the OAuth code flow. Since Hana's app uses that flow, she needs it. She finds the value in Zoom Marketplace under the OAuth redirect/allow list and adds it to her `.env` file next to her required app credentials:

```
ZOOM_CLIENT_ID=
ZOOM_CLIENT_SECRET=
ZOOM_REDIRECT_URI=
```